**What should I ask the owners of our cloud account before placing an EFS bucket there?**

*We're leaning toward an existing AWS account that already holds a few buckets.*

That's allowed, although Anthropic recommends a dedicated account: one holding only this bucket and never used for customer-owned storage by another Anthropic organization. Customer-owned storage is the Enterprise Frontier Safeguards (EFS, beta) feature that keeps Sealed Safety Data in your own Amazon S3 bucket.

The key question for the managing team is whether any automation could delete the bucket, its encryption key, or the roles that give Anthropic access. Some test accounts run a cleanup job that does this kind of deletion. The account must have no such automation, because removing any one of the three stops the bucket from working.